# Troubleshooting: the mcpdo daemon does not start

**Applies to:** MCP Inspector v2, when `mcpdo connect` or a command against a connection fails because the background daemon, `mcpdod`, did not come up.

**Find the daemon directory.** Everything the daemon writes for itself lives there: `mcpdod.log`, `mcpdod.lock`, `mcpdod.token` and, on Unix only, `mcpdod.sock`. The location is `MCP_INSPECTOR_DAEMON_DIR`, then `MCP_STORAGE_DIR`, then `~/.mcp-inspector`. The commands below assume the default on macOS or Linux.

**Read the log first.** `mcpdod.log` receives the daemon's stderr, and startup failures are recorded in it. The secret-store warning lands in the same file.

```bash
cat ~/.mcp-inspector/mcpdod.log
```

The log has mode `0600`, so read it as the user who ran `mcpdo`. It is also recreated every time the daemon starts, which means that it covers only the latest start. To keep the output of a failed attempt, copy it before you run another command that launches the daemon.

```bash
cp ~/.mcp-inspector/mcpdod.log ./failed-start.log
```

**Check which process holds the lock.** `mcpdod.lock` (also `0600`) allows only one daemon instance per directory and stores that daemon's pid. Compare it with the running processes, since the daemon sets its process title to `mcpdod`:

```bash
cat ~/.mcp-inspector/mcpdod.lock
pgrep mcpdod
```

If the pid belongs to a live daemon, that daemon is never taken over; end it with `mcpdo daemon stop` when you want a new one. If the daemon crashed, the next `mcpdo` command starts a fresh one that reclaims the lock and clears the stale socket. Re-establish the lost connections with `mcpdo connect`.